**Q: I'd like Claude Desktop on 3P to use a bearer token for Amazon Bedrock, but I don't want a long-lived key sitting in the managed profile. Can the app fetch one when it needs it?**

A: It can, through a credential helper. Set `inferenceCredentialHelper` to an executable that prints an Amazon Bedrock bearer token to stdout at runtime. The token then comes from that program, whereas `inferenceBedrockBearerToken` is a long-lived secret distributed in the managed profile.

Check what else you have configured. When several credentials are present, Claude Desktop on 3P prefers identity provider sign-in, in-app AWS sign-in and a named profile over the credential helper, and it prefers the helper over a bearer token. Setting `inferenceCredentialKind` explicitly removes the ambiguity.